When several Slack channels should give Claude identical guidance about one set of tools, that guidance can live in the instructions of a Claude Tag Bundle, a named set of access. Attach the Bundle to three channels, and all three share the same wording. A channel's or workspace's own instructions are a different thing, changed through Claude Tag settings when only that one place needs them. Bundles are managed with the Claude Tag API, a beta limited to Claude Enterprise organizations.